Zoom AI Services Scribe is Zoom's service for transcribing uploaded or stored media, and the `scribe` skill in the partner-built Zoom plugin (GitHub repository anthropics/knowledge-work-plugins) documents where it fits. Among the use cases the skill names are offline compliance or QA (quality assurance) workflows. It describes these workflows as needing three things: timestamps, channel separation, and speaker hints.